Developers who want to see how companies use Claude Opus 4.8 to power agentic products can watch two of them, Letta and Browserbase, explain their work. The two teams appear with an Anthropic staff member in a webinar that Anthropic offers on demand, under the title "Building Agents with Claude Opus 4.8: Live Demos with Letta and Browserbase."